New users of Anthropic's employment-legal plugin may not know what to do first or what the plugin can do. One offer near the end of setup addresses both problems: a concrete list of the plugin's strongest tasks, plus a recommendation to try `/termination-review` on a hypothetical termination because it best reveals how the risk calibration reads. Users who stated a concrete first task earlier in the interview don't receive it. The offer follows profile writing in the `cold-start-interview` skill of the claude-for-legal repository.